A support engineer for a ski resort operator gets a ticket that says only: "`403`, `compliance_configuration_restricted`, please fix." The failing tool calls the Claude Tag API, a beta for Claude Enterprise organizations, and the message reads:

```text
this organization's compliance configuration does not let Claude Tag store anything new
```

Two different setups produce this code:

1. **A restricted compliance configuration, such as zero data retention.** The API refuses every `POST` request. Even a `POST` that only clears a value is refused.
2. **A customer-managed encryption key (CMEK).** The API can refuse some requests.

Seeing which requests fail helps the engineer describe the problem, but the next step is the same for both causes: ask the Anthropic account team what the organization can change.